**After a 429 from the Claude API, does the Python SDK hammer the endpoint again immediately? How many times?**

It waits first, and it doesn't try many times. By default, the Anthropic Python SDK makes at most three attempts in all: the original request plus up to two retries. A 429 Too Many Requests is one of the errors covered, unless an `x-should-retry` header on the response says otherwise.

The pause between attempts has two possible sources. If the response includes a `retry-after` header, the SDK waits as long as that header says. Otherwise it uses a short exponential backoff, meaning that the wait grows from one retry to the next. The number of retries is configurable through the `max_retries` option.